**Delegating to specialists in the guided demo**

Delegation is the second capability that the company-briefing agent picks up in the guided demo of Anthropic's `anthropics/agent-sdk-workshop` repository. The agent hands work to specialist sub-agents, one of which is a fact-checker. Their specifications take the form of `AgentDefinition` specs kept in the Python file `subagents.py`. The behavior starts at Stage 2, when the learner flips the boolean `ENABLE_SUBAGENTS` in `config.py`.